**Scans and screenshots sent through one code path**

A car-insurance claims tool attaches every stored file to Claude the same way, using a template first written for written reports. Those still go through, but each request with a dent photo comes back as a 400 error.

In the Messages API, a file uploaded through the Files API is referenced by its `file_id` inside a content block, which is a typed piece of the message. The available types are `document`, `image` and `container_upload`. The file's type has to match the block's type, and a mismatch returns a 400 invalid file type error. An image file in a `document` block is exactly that case.

The fix is to choose the block per file. The tool should record each upload's kind next to its `file_id` and place the photos in `image` blocks.